`anthropic-java`, published under the group `com.anthropic`, is the Maven artifact that supplies the Anthropic Java SDK for Claude Managed Agents (beta). This example declares version 3.24.0:

```xml
<dependency>
    <groupId>com.anthropic</groupId>
    <artifactId>anthropic-java</artifactId>
    <version>3.24.0</version>
</dependency>
```

With the dependency in place, import `AnthropicOkHttpClient` from the package `com.anthropic.client.okhttp` and build the client by calling `fromEnv()`, which resolves credentials from the environment.

```java
import com.anthropic.client.okhttp.AnthropicOkHttpClient;

var client = AnthropicOkHttpClient.fromEnv();
```